**Q: When someone opens an issue in Canopy, what are they meant to see? A whole new page?**

The Canopy build plan, `prompts/canopy/BUILD_PLAN.md` in Anthropic's archived GitHub repository anthropics/riv2025-long-horizon-coding-agent-demo, specifies a panel 680px wide that slides in from the right, or a modal overlay on smaller screens. Inside is a large, editable summary field and a status dropdown. The description uses a markdown editor with a preview toggle, and it auto-saves on blur, that is, when the field loses focus. An Activity section has three tabs, All, Comments and History, along with a comment input that supports markdown and @ mentions with user autocomplete.